`run_once()` is the method to edit when the Accounting Email Listener hits rate limits. The listener, a Python Gmail script in the email-agent demo of anthropics/claude-agent-sdk-demos, pauses for 0.5 seconds between labeling operations, and that delay should be increased inside `run_once()` if the limits are reached. API quotas for the project can be reviewed in the Google Cloud Console.